An 84% reduction in token consumption was the result Anthropic reported on September 29, 2025 for a web search evaluation lasting 100 turns. In the same test, agents finished workflows that context exhaustion would otherwise have caused to fail. Anthropic credited both outcomes to a Claude Developer Platform feature that removes stale tool calls and results from the context window, called context editing.